A deployment moving Claude Haiku 4.5 from Microsoft Foundry to Claude Platform on AWS can keep its model string unchanged, since both platforms use the undated `claude-haiku-4-5`. Moving to Amazon Bedrock instead calls for one edit. The ID there is also free of a date, but it begins with the vendor name and a dot, which yields `anthropic.claude-haiku-4-5`.